**`agent_id` on Claude Code events**

`agent_id` is an OpenTelemetry event attribute, available from Claude Code v2.1.310, that identifies the subagent that raised an event, with a value such as `a3f2c1b4d5e6f7a80`. Events that carry it include a subagent's API and tool events, its `assistant_response` events, and `subagent_completed` for the finished subagent. It is absent on main-session events and on in-process teammate events. The `agent_id` on the subagent's trace span is either the same value or adds a label after the leading `a`, as in `acompact-3f2c1b4d5e6f7a80`.